Two teammates at a software vendor disagree. Noor thinks their agent's shallow account reviews mean the data is too thin, while Felix suspects the instructions. They want an experiment that changes only the wording.

The account-intelligence breakout in Anthropic's Agent SDK workshop offers that comparison on account A-2201. The system prompt, the agent's standing instructions, sets how deeply it investigates. A prompt that says "summarize health" gets a summary, a dashboard readout that typically rates the account "Strong". A prompt that says "check the playbooks" leads the agent to `kb-churn-signals` and its rule that executive sponsor departure trumps usage metrics.

To see it, they run `./workshop breakout account-intelligence` with the starting `SYSTEM_PROMPT` in `config.py`, then strip the prompt to "summarize the account" and run it again. The second run should miss the sponsor risk.